**I usually have several Claude Code sessions going and lose track of which one is waiting for me. Is there one place to see them all?**

Agent view does this. Claude Code 2.1.139, released May 11, 2026, added it as a Research Preview. It put every Claude Code session into a single list, whether the session was still running, blocked on you, or done, so the ones waiting for your input appeared next to the ones that were busy or finished. The command to open it was:

```
claude agents
```

Since agent view arrived in 2.1.139, check your installed version with `claude --version` if the command doesn't bring up the list.